**Q: I limited models in one group's Claude Code configuration, but a member of that group sees a different set in cloud sessions. Why?**

A group's model limits hold in local Claude Code sessions, while cloud sessions follow a different list. They are held to the `availableModels` list in the catch-all, the **Everyone else** configuration for members who match no group configuration.

If you have no catch-all, the list comes from your organization-wide configuration, even after switching to group-based mode. If you have a catch-all but it omits `availableModels`, members aren't limited by that list in cloud sessions. To restrict cloud sessions with that list, include it in your catch-all. Group configurations are for Enterprise plans and aren't available yet with HIPAA enabled.